building-b2b, one of the skills in the Celigo plugin in the Claude marketplace, is for building Celigo B2B Manager EDI (electronic data interchange) integrations. Its coverage spans five areas: trading partner onboarding, EDI profiles, file definitions, X12/EDIFACT flow patterns, and transaction monitoring. The plugin's listing gives onboarding partners as one of the occasions for using it.